A high school algebra teacher wants a clipboard sheet for jotting down who tried which strategy as she walks the room, with the likely errors in view.

For math lessons, the `k12-lesson-plan-creation` skill in Anthropic's k12-teacher-skills repository lays out an observation template, the `id: "observation_template"` document in `lesson.json`. It has four sections:

```
sections:
  "How to use this"        one-paragraph instructions
  "Look-fors"              from_shared:look_fors
                           fill_table headers=[Student, Strategy seen, Next step] blank_rows=8
  "Anticipated challenges" from_shared:misconceptions
  "Exit-ticket sort"       from_shared:exit_ticket
```

The `fill_table` gives her 8 blank rows headed Student, Strategy seen and Next step. Each `from_shared` line pulls content registered in the lesson's `shared` block: the look-fors, the misconceptions and the exit ticket.